A sales rep needs a slide deck by Friday. After his Claude layout changed, he sees only a button for starting a conversation and can't find where decks or templates begin.

He has the new look, the beta layout for Claude on the web and Claude Desktop that is rolling out gradually on Free, Pro, Max, and Ultra plans. In its sidebar, clicking "New chat" starts a chat. To start a project, doc, deck, or design, he hovers over "New chat" and clicks the arrow. He may see "Create" instead, and in that case he clicks that.

Templates have moved too. They are under the same arrow next to "New chat" (or "Create"), and also under New in Library, the sidebar area that holds chats and artifacts.